An organization that relies only on sign-in through the operating system's Microsoft Entra broker should not turn on the browser fallback in Claude Desktop on 3P. The reason lies in the app registration: the fallback needs a loopback address listed under **Mobile and desktop applications** next to the broker's own redirect URIs, and with that address in place, Entra ID accepts browser sign-ins for the registration from any device. The address is `http://127.0.0.1/callback`, and the setting that needs it is `browserFallback`, available for `inferenceGatewayOidc` and `inferenceIdpOidc` from version 19.28495.1.